**Q: Raised hands, spotlight, pinning. Which ZoomMtg calls?**

For hands, the Zoom Meeting SDK Web Client View has `ZoomMtg.raiseHand`, `ZoomMtg.lowerHand` and `ZoomMtg.lowerAllHands({})`. Video is spotlighted with `ZoomMtg.operateSpotlight` and pinned with `ZoomMtg.operatePin`, and both take `action: 'add'` or `action: 'remove'`. `ZoomMtg.allowMultiPin({ allow: true })` allows multi-pin. In the Client View skill of the Zoom plugin for Claude, the example for `raiseHand` passes `userId`, while the examples for `lowerHand`, `operateSpotlight` and `operatePin` spell the key `oderId`.

```javascript
ZoomMtg.raiseHand({ userId });
ZoomMtg.lowerHand({ oderId });
ZoomMtg.lowerAllHands({});

ZoomMtg.operateSpotlight({ oderId, action: 'add' }); // or 'remove'
ZoomMtg.operatePin({ oderId, action: 'add' }); // or 'remove'
ZoomMtg.allowMultiPin({ allow: true });
```